A consulting firm's developer builds a dashboard that groups staff conversations in claude.ai by client engagement. So far she has asked consultants to type a billing number into each chat's title, and she parses it out with a regular expression.

Chat tags fit this job. In eligible Claude Enterprise organizations, users can set tags, such as a cost code, on a chat that isn't in a project. The Compliance API, which exposes Claude Enterprise chat content, returns them from two endpoints: List chats and Get chat messages. Both include a `tags` object mapping each tag's key to its current value:

```json
{
  "tags": {
    "cost_code": "CC-4410"
  }
}
```

Her dashboard can group by `cost_code` straight from the chat list. The calls need a Compliance Access Key with the `read:compliance_user_data` scope. The Claude Help Center article "Track spend by cost code with project tags" explains which organizations are eligible.